**Limits of the Claude Tag sign-in toggle: location and reading**

The Claude Tag sign-in toggle (**Restrict to roles with Claude Tag access** on Enterprise, **Restrict to your organization** on Team) has limits that remain after it is turned on. Claude doesn't check where someone with a connected account sends a message from. People who haven't signed in can still read Claude's replies in the Slack channels they belong to, and Claude can read their posts as context.